GC AI, the legal platform for in-house teams that uses Claude as its intelligence layer, has a time-savings figure drawn from a structured survey of more than 100 active customers. In that survey, in-house legal teams reported saving an average of 14 hours per week by using the platform. The figure appears in Anthropic's customer case study on GC AI and reflects what the surveyed teams reported themselves.